A general counsel has a call with the CEO in twenty minutes and needs to say how far the deal is from closing and what remains open.

Running `/corporate-legal:closing-checklist` with no status update triggers Mode 4, "What's blocking," in the closing-checklist skill of Anthropic's claude-for-legal corporate-legal plugin. The result is a report titled "Closing Checklist Status" with the deal code and date. Its top lines give the target close date, the number of days out, and item counts: total, done, in progress and not started.

Below that, items are sorted into four sections:

- 🔴 Blocking and at risk
- 🟡 Blocking, on track
- ✅ Complete
- Not blocking (post-closing, informational)

Completed items appear as a count with a collapsed list, and non-blocking items as a count. Like every output of the plugin, the report is a draft for attorney review.